Before recommending an add-on to his team, an engineering manager at a logistics firm wants to know exactly which monitoring tasks it covers. His people have a mixed backlog: an old tracing library to replace, a dashboard to build and a new hire who needs the basics.

The Honeycomb plugin in the Claude plugin marketplace lists six skills, which he can match against that backlog:

- `beeline-migration` handles the move from Honeycomb Beelines to OpenTelemetry.
- `create-honeycomb-board` designs and creates boards, meaning dashboards.
- `metrics-queries` covers querying OpenTelemetry metrics datasets.
- `observability-fundamentals` teaches first principles.
- `otel-genai-instrumentation` covers instrumenting GenAI/LLM applications.
- `otel-instrumentation` covers OpenTelemetry SDK setup and custom instrumentation.

If the old library is a Honeycomb Beeline, his three items map to the first, second and fourth skills on the list.